A solutions architect is comparing ways to run the same assistant and wants to see, side by side, how one agent is set up for each option.

In the anthropics/commerce-agents repository, both roles (the shopping agent and the merchant agent) follow one folder pattern, with a directory for each of the three paths:

- `runtime-messages-api/` is the Messages API path. It holds `ShoppingAgent`, `MerchantAgent` and the merchant analysis delegate.
- `runtime-agent-sdk/` is the Claude Agent SDK path. It presents each agent as `ClaudeAgentOptions`, with a console.
- `managed-agents/` is the Managed Agents path. It holds the manifest directory, including the derived `system.md`, and the role's MCP server.

Beside these, each role has a `skills/` folder with five flows, each described by one `SKILL.md`. The architect can open the three directories under `shopping-agent/` or `merchant-agent/` and compare them directly.